**The engineers' coding sessions are missing from the write-up**

An engineering director opens an analysis of her department's Claude usage and is puzzled. Her developers spend most of their day in Claude Code, yet the write-up shows only planning chats and document work. Her organization has zero data retention set for Claude Code.

This is expected behavior for smart reports, the Claude Enterprise feature that analyzes how a team uses Claude. If an organization uses zero data retention for Claude Code, its smart reports cover chat and Claude Cowork and leave out Claude Code. The feature still works once it is turned on in the organization's settings, but the workstreams, spend and pain points it describes come only from chat and Cowork sessions. She should read the report as a picture of those two products, not of her team's Claude Code activity.